**Q: The model asked for two tool calls at once during MCP sampling. Can both results go back together, or does each need its own message?**

They can go back together. In the Model Context Protocol (MCP) 2026-07-28 schema, a `SamplingMessage` with role `user` can carry several `tool_result` blocks when `content` is an array:

```json
{
  "role": "user",
  "content": [
    {
      "type": "tool_result",
      "toolUseId": "call_123",
      "content": [{ "type": "text", "text": "Result 1" }]
    },
    {
      "type": "tool_result",
      "toolUseId": "call_456",
      "content": [{ "type": "text", "text": "Result 2" }]
    }
  ]
}
```

Each block's `toolUseId` identifies the tool call it answers and MUST match the ID of an earlier `ToolUseContent` block, which is the assistant's request to call a tool. These sampling types are deprecated as of protocol version 2026-07-28 (SEP-2577) and stay specified for at least twelve months.